**Code review: a batch status script for Google Cloud (Anthropic managed)**

The pull request adds a shell script that a scheduler runs repeatedly to watch a Message Batch, using the Retrieve a Message Batch endpoint of Claude's Message Batches API:

```bash
curl https://claude.googleapis.com/v1/projects/$ANTHROPIC_GOOGLE_CLOUD_PROJECT/locations/global/workspaces/$ANTHROPIC_GOOGLE_CLOUD_WORKSPACE_ID/invoke/v1/messages/batches/$MESSAGE_BATCH_ID \
    -H 'anthropic-version: 2026-10-21' \
    -H "Authorization: Bearer $(gcloud auth application-default print-access-token)" \
    > batch_results.json
```

**URL and authentication: approved.** The host is `claude.googleapis.com`, the path carries the project, the `global` location and the workspace ID, and `/invoke` precedes the API path. The Bearer token comes from `gcloud auth application-default print-access-token`, which matches the Google Cloud (Anthropic managed) form of this request.

**Running it on a schedule: approved.** This endpoint is idempotent and can be used to poll for the batch's completion.

**Output file name: change requested.** `GET /v1/messages/batches/{message_batch_id}` returns a `MessageBatch` object, so `batch_results.json` mislabels what is saved. Rename it to `batch.json`. To get the results, add a step that reads `results_url` from the response and makes a request to that URL.

**Error handling: change requested.** The script writes the body to disk without looking at the HTTP status. This endpoint can answer with status 400 and either `claude_code_key_creator_not_member` or `organization_on_hold` as the value of `error.details.error_code`. Log that value when it is present. Add a fallback branch too, because any method, this one included, can return the general HTTP errors.